**Pairing session: choosing Guzzle options for `createStream()` in the Claude API PHP SDK**

Mara and Ilya are adding a streamed report generator. Ilya has the keyboard.

**Ilya:** I'll pass `'transporter'` with a five-second Guzzle timeout in this request's `requestOptions:`, as we do for `create()`.

**Mara:** On `createStream()` that key is ignored. The per-request option for streaming is `'streamingTransporter'`.

**Ilya:** Renamed. But our reports take far longer than five seconds. Won't they be cut off?

**Mara:** That depends on one flag. With `'stream' => true` on the Guzzle client, the timeout limits only the wait until the response starts. Leave the flag out and you receive nothing until the whole response is in, and the five seconds apply to the full stream.

**Ilya:** So the flag stays. What if the stream starts quickly and then freezes halfway?

**Mara:** The `'timeout'` no longer helps at that point. Guzzle's `'read_timeout'` is the option that limits a stall mid-stream.

They settle on this array, to be passed as `requestOptions:` on the `createStream()` call:

```php
use GuzzleHttp\Client as GuzzleClient;

$options = [
    'streamingTransporter' => new GuzzleClient([
        'timeout' => 5.0,
        'stream' => true,
        'read_timeout' => 10.0,
    ]),
];
```

**Ilya:** Our handler catches the SDK's exceptions. Is a stall covered?

**Mara:** No. The `'read_timeout'` error comes from the HTTP client, so the code that reads the stream has to be ready for an error that isn't one of the SDK's.

**Ilya:** And the SDK's plain `'timeout'` option?

**Mara:** It isn't enforced, so by itself it has no effect. The limits have to be on the Guzzle client.